Can the person using this design accomplish their goal? Is the navigation intuitive? Are the interactive elements obvious? Are any of the steps unnecessary? Those four questions test how well a design serves the people working through it. They form the Usability check, which follows First Impression in the critique framework of the design-critique skill in Anthropic's Design plugin (anthropics/knowledge-work-plugins).